A toy wholesaler's developer validates an assistant's suggested restocks once, when they are proposed, and tracks them in a spreadsheet with hand-typed labels. Nothing rechecks a suggestion when someone finally acts on it hours later.

The merchant agent in Claude for commerce, an open-source reference blueprint, treats every proposed write as a staged change. That holds for a listing update, a price change, an inventory action, a promotion, or a campaign. The server generates an ID for the staged change, and the operator sees it as a preview card.

Guardrails run twice: first when the change is staged, then again when it is applied. They include maximum price move, promotion depth, restock size, campaign budget, and protected fields. The wholesaler's restock would thus meet the restock size check at both points, and it also needs a person's approval outside the conversation.